**Access from Australia, New Zealand and the Pacific islands**

Beyond Australia and New Zealand, many Pacific locations have access to Anthropic's assistant. Residents of Papua New Guinea, Fiji, Vanuatu and the Solomon Islands can use it, along with those of Samoa, Tonga and Tuvalu. Palau, Nauru, Kiribati, Micronesia, the Marshall Islands and the Mariana Islands are also covered. The Claude Help Center names each in "Where can I access Claude?", its list of places where Claude is available.